A developer on an architecture firm's drawing-review tool writes a nightly script that fetches files stored through the Claude API. She goes hunting for a special download permission and can't find one.

Claude Models on Google Cloud (Anthropic managed) folds downloading into the IAM permission `files.get`. That one permission authorizes two routes. `GET /v1/files/{file_id}` returns a file's metadata, and `GET /v1/files/{file_id}/content` downloads what the file contains.

Each of the predefined roles includes `files.get`: `roles/claude.admin`, `roles/claude.user` and `roles/claude.viewer`. The lowest of them is therefore sufficient for her script, and she grants `roles/claude.viewer` on the Google Cloud project.

The pairing also tells her what a Viewer grant means for anyone else on the team. A holder of `roles/claude.viewer` isn't limited to seeing details about files; that person can download the content too.